**My runbook for MCP tunnels on Claude Platform has a last step: "revoke the federation token used by setup." Where is the button for that?**

Delete that step. When you install MCP tunnels (research preview) with Docker Compose and programmatic access, the setup component authenticates through Workload Identity Federation, which lets the host use an OIDC token from its own identity provider. It uses that access to fetch the tunnel token, generate a CA and server certificate, and register the CA with Anthropic. Workload Identity Federation tokens are short-lived, with a default lifetime of 1 hour, and they expire automatically. Once setup has completed, nothing is left to revoke. If you re-run the setup component later, for example to rotate the tunnel token, mint a fresh `ANTHROPIC_IDENTITY_TOKEN` first.